**Q: Can my self-hosted runner wrapper find out who created the session from a token? And does that token update while the session runs?**

In Claude Code self-hosted environments (public beta, Team and Enterprise plans), the runner puts the session JWT in the wrapper script's environment as `CLAUDE_CODE_SESSION_ACCESS_TOKEN`. It carries the prefix `sk-ant-cc-`, and its `act` claim identifies the session creator, including the creator's email when the surface that created the session recorded it.

The variable doesn't update. It holds the token as of spawn time, and refreshes go to the child Claude Code process over stdin, so the wrapper sees only the initial value. One exception applies: behind a self-hosted Agent Proxy, the variable holds a token that works only through the proxy, unless the runner registers directly.